A real-estate listing writer built on the Claude Messages API first stored its brand guidelines with the default setting. Two minutes later the developer resends the identical text, now asking for an hour of retention, and expects the stored copy to last through a half-hour break.

Prompt caching entries have a TTL, or lifetime, and the first request created a 5-minute entry. A request that reads an entry cached with a 5-minute TTL restarts that entry's 5-minute lifetime, even when the request now sets `"ttl": "1h"`. The resend therefore renews five minutes. For guidelines that are reused at gaps between 5 minutes and an hour, the developer uses the 1-hour marker on the request that writes the entry:

```json
"cache_control": {"type": "ephemeral", "ttl": "1h"}
```